The compliance review agent is one of the ideas for the Freeform ("Build Your Own") breakout in Anthropic's agent-sdk-workshop. Its purpose is to check documents against policy. Two pieces of the workshop's component library make it up: the `knowledge` tool category and the `verifier` sub-agent. As with any Freeform build, neither is selected in advance, so the participant chooses them and writes the system prompt in `config.py`.